At a small investment firm, only one senior analyst knows exactly how the team evaluates a stock. When she is on leave, colleagues dig through her old files and try to copy the method.

A Claude Cowork plugin addresses this. A plugin is a packaged set of skills, each skill being one playbook, and it teaches Claude a team's way of working. With the team's finance plugin installed, Claude knows how that team analyzes equities. The same holds elsewhere in the firm: a legal plugin gives Claude the legal team's contract playbook.

The expertise travels with the install rather than with the person. Once the analyst's method is captured in a plugin, it stops being her private playbook and becomes a shared toolkit that anyone on the team can install.